Naming and lifespan are distinct questions for someone maintaining a service built on Claude Opus 5. When the doubt is how an identifier works, whether a model ID, an alias or a pinned snapshot, the answer on Claude Platform is in "Model IDs and versioning". When the doubt is what lifecycle status a model holds and what retirement commitment applies to it, for Claude Opus 5 or any other Claude model, the page to consult is "Model deprecations".